**Can I rely on `user_message_uuid` being on every result in the TypeScript Agent SDK, errors included?**

Yes on v0.3.265 or later, for any turn that answered a message you sent with a `uuid`. Every result of such a turn echoes that ID in `user_message_uuid`. Older releases had gaps:

* **Before v0.3.265:** the success result of a turn started by a regular message (one without `isSynthetic: true`) lacked the field when the turn sent no API request or ended with a deferred tool call.
* **Before v0.3.246:** error results lacked it as well.
* **Before v0.3.216:** no result carried it.

If your matching logic assumes the field is always there, run v0.3.265 or later. A result that answers no message of yours omits the field regardless of version.